**Q: If the imageio authors had been warned that their code could cause losses, I assume the BSD terms stop shielding them from damages?**

The license text says the opposite. In the BSD 2-Clause License, reproduced for imageio 2.37.0 and imageio-ffmpeg 0.6.0 in the `THIRD_PARTY_NOTICES.md` file of anthropics/skills, the exclusion of liability applies "EVEN IF ADVISED OF THE POSSIBILITY OF SUCH DAMAGE." It states that the copyright holder and contributors are not liable for direct, indirect, incidental, special, exemplary or consequential damages arising from use of the software. The same paragraph provides the software "AS IS" and disclaims express and implied warranties, including the implied warranties of merchantability and fitness for a particular purpose.